When striking one word would close a gap between a policy and a regulation, the sentence around it should stay. The same logic runs upward: a sentence goes before a paragraph does, and a paragraph goes before a whole section. Sections that the gap doesn't affect are left as they are, and the policy as a whole is not restyled. This is the smallest-possible-edit rule that `/regulatory-legal:policy-redraft`, a skill in Anthropic's claude-for-legal repository, sets for its marked-up redrafts.